Three salespeople tell the help desk that Claude works on their laptops but not on their iPhones or Android phones. Malik, on the help desk rota, wants to rule out an organization-wide change before troubleshooting each handset.

The Compliance API feed at `GET /v1/compliance/activities` shows such changes. He looks in `ClaudeOrganizationSettingsUpdated` activities for an `updates` entry of type `public_mobile_apps_enabled`. It records whether the "Mobile app restriction" setting allows or blocks Claude's mobile apps other than Claude for Intune, such as Claude for iOS and Claude for Android.

When `current_value` is false, those apps are blocked, and the chosen option is either "Block unmanaged apps" or "Block all mobile apps". When it is true or null, the setting does not block them, which is the option "No restriction". Claude for Intune is tracked by a separate entry, `managed_mobile_apps_enabled`.